**Q: What's `connection_id` for in the Linked billing token response? Can I look at it to see which org linked?**

It identifies the connection between the customer's Claude organization and your user profile. Save it with the customer's record, because your back end uses it to end the connection later.

As for the organization, the response to the code exchange doesn't say which one the customer selected. In this Claude Platform OAuth beta, the exchange at `https://auth.claude.com/v1/oauth/token` returns `connection_id`, an `access_token` and, if you asked for `offline_access`, a `refresh_token`. The stored ID also helps when you verify the link: your app's **Overview** tab in the Claude Console lists the customer under **Linked customers** with that connection ID.